**Is this a bug? Our admin turned off "Allow members to create personal environments", yet the API returns true.**

That is the expected result, because the flag is inverted relative to the admin toggle. In the Compliance API's effective organization settings (GET `/v1/compliance/organizations/{organization_id}/settings`), the boolean is named `claude_code_personal_environments_disabled`, and it is true when "Allow members to create personal environments" is off.

True means that members are blocked from creating personal Anthropic-hosted environments for Claude Code. They are also blocked from starting cloud sessions or scheduled tasks in those environments. If your script reads true as "allowed" for every boolean, handle this one separately and read true as "blocked".